**Q: Claude can't even do a plain read on Cloud Build through our Claude Tag Google Cloud identity. I thought only token-creating calls were blocked?**

Some services are refused entirely. With **Block requests that mint new credentials** on, the default for Google Cloud identities in Claude Tag's federated agent access, every request to a long list of services is refused, whether the service is named in the host or in the path.

The list includes Security Token Service, IAM, IAM Service Account Credentials, API Keys, Secret Manager, Cloud KMS, Cloud SQL Admin, AlloyDB, Cloud Build, Cloud Tasks, Cloud Scheduler, Workflows, Google Kubernetes Engine, Dataproc, Cloud Shell, and the Google Workspace Admin SDK, among others. IAM grants don't override the refusal. This is current behavior and may change.